A support lead at a subscription business asks her engineer whether agents helping with a sign-up form could see just the end of a customer's account number, enough to confirm it's the right one.

According to the Form Completion Assistant use case in the partner-built Zoom plugin (Anthropic's knowledge-work-plugins repository), this is partial masking, and the Zoom Cobrowse SDK does not support it natively. Showing only the last 4 digits requires a custom implementation. The use case offers this helper as an example:

```javascript
function partialMask(value) {
  return '*'.repeat(value.length - 4) + value.slice(-4);
}
```

The function replaces every character except the final four with an asterisk. The use case suggests partial masking for account numbers and for phone numbers, where it proposes showing the area code. The engineer's answer is yes, with custom code to write.